Devon, an internal-tools developer at a logistics firm, pre-approved a connected service's tools and switched his agent to run without stopping. His approval function keeps firing for one of those tools anyway, with the message `Your organization requires approval for this tool`.

That text is the reason the Claude Agent SDK passes to the `canUseTool` callback when a claude.ai connector tool has been set to `ask` by the organization. Such tools leave permission evaluation at the ask-rules step, before the permission mode and allow rules are applied. Every call goes to the callback, even in `bypassPermissions` mode and even when an allow rule matches.

Devon should handle these calls in `canUseTool` and make the approval decision there. Switching to `dontAsk` mode won't let them run: that mode never prompts, so the call is denied instead.